**Q: Never seen an "extfile" before. What do I write in `data/tls.ext` for the Claude MCP tunnels quickstart?**

It's a short text file of certificate extensions that OpenSSL applies, through `-extfile data/tls.ext`, when your CA signs the proxy's server certificate. The quickstart for MCP tunnels (research preview on Claude Platform) creates it like this on macOS/Linux:

```bash
cat > data/tls.ext <<EOF
subjectAltName = DNS:${TUNNEL_DOMAIN},DNS:*.${TUNNEL_DOMAIN}
authorityKeyIdentifier = keyid,issuer
extendedKeyUsage = serverAuth
EOF
```

There are three lines in total. The first lists two DNS names, the tunnel domain and its wildcard. The second sets the authority key identifier to `keyid,issuer`, and the third sets extended key usage to `serverAuth`. Export `TUNNEL_DOMAIN` first, using the domain shown for your tunnel in the Claude Console.